**Getting an earlier-generation Claude model to think**

Models released before Claude Opus 4.6 and Claude Sonnet 4.6 need an explicit token allowance for extended thinking. With `max_tokens` at 16000, an allowance of 8000 is valid, 512 is too small (the floor is 1024), and 16000 is too large (it has to be less than `max_tokens`). In a raw Messages API body the allowance goes in `budget_tokens`, alongside the `enabled` type:

```json
"max_tokens": 16000,
"thinking": {"type": "enabled", "budget_tokens": 8000}
```

Opus 4.6, Sonnet 4.6 and later models should use adaptive thinking instead.